**Teaching Claude when to use your connector**

An MCP server, shown to Claude users as a connector, gives Claude tools such as a dice-rolling `roll_dice`. A developer may also want to give Claude guidance on when that connector should be used. A skill provides this guidance. To ship the connector and the skill together, bundle them in a plugin, and both can then be submitted to the directory.